**A member can't get into Claude after the Enterprise cutover**

When one person is still without access after an organization has moved from Claude Team to Enterprise, a missing seat is a possible cause. The migration doesn't always map every user to a seat tier automatically, and anyone left out stays blocked until an admin fixes the assignment. Admins are advised to check everyone's seat once the cutover is done, with an eye on the heaviest users. Affected members appear as "No seat assigned."